Yuki uses vim mode in the Claude Code CLI and often rereads earlier output in the transcript viewer. Sometimes she holds `Space` to speak and no recording starts, or the conversation just pages along.

Voice dictation starts from holding or tapping `Space` only where that keypress would otherwise type into the prompt. In the transcript viewer, `Space` pages through the conversation. In vim mode outside INSERT, it is a command.

The solution is to rebind the dictation key, the `voice:pushToTalk` binding, to a modifier combination like `meta+k`. With that binding Yuki can dictate outside INSERT. She can also dictate from the transcript viewer, provided she uses hold mode, in which recording runs while the key is held and which `/voice hold` enables.